Over $150K in savings, counted up to the time of Anthropic's case study, came from handing talent screening entirely to AI. Results that had been a matter of weeks arrived in minutes, and throughput was uncapped. The company reporting these outcomes from its 100% AI-powered talent screens was Braintrust, a recruiting platform built with Claude.